**Responses and streams specific to Resumable Messages**

Resumable Messages defines its own response fields, stop reasons and stream events for requests that enable it. The feature is a Claude Platform beta for resuming a turn, with the header `resumption-2026-10-08`. Two details affect client code. A resumption token arrives only at the end of a response. In a stream, a delta can carry `replayed: true`: the client skips it in the display if that output was already shown, yet still builds the block from every delta. The `end_turn` and `tool_use` stops each have their own steps.